Priya is building an internal tool that must pull her company's recorded Zoom meetings into one place, and she would rather not read all of Zoom's developer documentation first. The Zoom plugin, kept under `partner-built/zoom-plugin` in Anthropic's knowledge-work-plugins GitHub repository, fits her case. It is a Claude plugin for planning, building and debugging Zoom integrations, and it points to the right Zoom references without requiring the whole documentation tree to be read.

Inside its `rest-api` skill sits a reference file, `skills/rest-api/references/recordings.md`, that covers the Zoom REST API endpoints for accessing and managing Zoom cloud recordings. The file describes how to list, get, delete and download recordings, which file types a response contains, and which scopes are required. Priya can begin her design there.